After turning on the `fallbacks` request field, a developer of a tabletop-campaign planner wonders what her code will receive once another model has stepped in. The planner streams replies in its chat view, makes non-streaming calls for exported summaries, and carries conversations over many turns.

She is using server-side fallback on the Claude API, in which a fallback model takes over a refused request. What a response holds after such a fallback is defined for both cases, with streaming and without it, so she should check the chat view's parser against the streaming definition and the export code against the non-streaming one. A third definition covers what to send back on the next turn. Since the planner continues conversations after a fallback, the code that builds each follow-up request should follow that rule as well.